**Division of labor between client and agent**

An outcome in Claude Managed Agents (beta) shifts most of the responsibility for finishing a task away from the client. Knowing which duties remain prevents both redundant code and rejected requests.

The client's first duty is to define the work. It creates an ordinary session, as in this Python SDK call:

```python
session = client.beta.sessions.create(
    agent=AGENT_ID,
    environment_id=ENVIRONMENT_ID,
    title="Financial analysis on Costco",
)
```

Nothing about the goal appears among these parameters: `outcome`, `rubric` and `description` are not fields of `sessions.create()`. The description and rubric travel in a `user.define_outcome` event, sent with `client.beta.sessions.events.send` or placed in `initial_events`.

Persistence is the agent's duty. It iterates, receives the grader's feedback and revises until the outcome reaches a terminal result, all unprompted. A client timer that posts "please continue" has no job to do and should be removed.

Guidance is shared. When the client has something substantive to add, such as a preferred layout for the spreadsheet, it may send a `user.message` mid-outcome. Two states refuse that message with a 400 because they accept only settle events: waiting on the client (`stop_reason: requires_action`) and paused at the session budget (`budget_reached`). Async tools relax the first case, in that the steering message is usually accepted at `requires_action`.

Delivery is split in two. The agent saves its artifact under `/mnt/session/outputs/`, the standard location for session outputs, which does not exist on self-hosted sandboxes. After the session goes idle, the client retrieves the files from the Files API using `scope_id=session.id`.